**Carrying a size cap over to a managed agent**

For months, a grant-discovery service has capped the length of funder pages in its Messages API calls with this definition of Claude's web fetch tool:

```json
{"type": "web_fetch_20250910", "name": "web_fetch", "max_content_tokens": 100000}
```

The team is now porting the service to Claude Managed Agents and wonders whether the cap survives the move. It does. In Managed Agents, web fetch is on by default in the agent toolset, and the toolset's `web_fetch` entry also accepts `max_content_tokens`. The parameter limits how much fetched content is included in the context and truncates the excess. It is approximate and covers text content, leaving binary content such as PDFs unaffected.

Some Messages API options do not carry over. Web fetch in the Managed Agents toolset comes without `max_uses`, `citations` or `cache_control`.